**`IS_DEMO`**

`IS_DEMO` is an environment variable that hides the email and the organization from the Claude Code UI. It was added in version 2.1.0, released on January 7, 2026, and was described as useful for streaming or recording sessions. The two items it removes from view are the email and the organization.

```
IS_DEMO
```